**Client-side state in the async tools reference client (Python)**

`approved`, `asked`, `closed` and `seen` are the four collections declared at the top of the Python reference client for Claude Managed Agents sessions with async tools, the mode in which the agent keeps working while tool calls are open.

```python
seen: set[str] = set()      # event IDs already handled
closed: set[str] = set()    # IDs of the calls that have a result
asked = {}                  # custom tool calls that wait for the echo of a confirmation
approved: set[str] = set()  # IDs of the calls that this client allowed
```

All four live in process memory and start empty on each launch. A client that has to carry on after a restart needs more than these declarations, including storage that outlives the process.